**I'm a little nervous about this. If I connect Claude to New Relic, could it edit our alert policies or see other teams' accounts?**

It can't edit your alert policies, because the New Relic connector for Claude is read-only. Claude can review policies, dashboards and telemetry through the connector, but it doesn't change them. Visibility follows your own permissions: Claude sees only the accounts and data that your New Relic user can access. If your user can open another team's account, that account is within Claude's view too, and if your user can't, Claude can't see it through the connector either.